Kenji runs a recipe newsletter and drafts issues with `claude-haiku-4-5` through the Anthropic Python SDK. He typed 1000 into his request expecting full-length drafts every time. Most replies come back much shorter, and one long reply stopped before it was finished.

Both results match how the `max_tokens` parameter of `client.messages.create()` works. It is a safety limit on response length, not a target. `claude-haiku-4-5` writes what it thinks is appropriate and makes no attempt to reach the number, which explains the short drafts. When a reply does hit the maximum, generation stops even if there is more to say, which explains the unfinished one.

```python
message = client.messages.create(
    model="claude-haiku-4-5",
    max_tokens=1000,
    messages=[{"role": "user", "content": "Draft an issue about lentil soup."}]
)
```

In this call, `client` is the `Anthropic()` client, and output ends after 1000 tokens at most.